Materials from Anthropic-run Code with Claude workshops are gathered on GitHub in anthropics/cwc-workshops. Inside that repository, the folder `how-we-claude-code/` holds the workshop titled "How We Claude Code." Anyone who uses it should know its status: it is a workshop sample, it receives no maintenance, and contributions to it are not accepted.